A parallel workflow, as Anthropic describes it, distributes independent tasks across multiple agents that execute simultaneously and don't hand off work to each other. Their outputs are then aggregated or synthesized, an approach that resembles the fan-out/fan-in pattern from distributed systems. It can finish faster when tasks don't depend on each other. The tradeoffs are higher cost, because of multiple concurrent API calls, and the need for an aggregation strategy.